# How a subagent gets started in the Claude Agent SDK

A subagent is a separate agent instance that the main agent of a Claude Agent SDK application spawns for a focused subtask. It can start in several ways.

**Automatic invocation.** Every subagent definition carries a `description`. Claude weighs the task against each `description` and decides by itself when to delegate. A subagent named `performance-optimizer` with the description "Performance optimization specialist for query tuning" fits a prompt about optimizing queries. Because the match depends on this text, descriptions should be clear and specific.

**Explicit invocation.** When a particular subagent should do the work, the prompt names it:

```text
"Use the code-reviewer agent to check the authentication module"
```

**Forks.** Most subagents start with a fresh conversation. A fork is the exception, because it copies the conversation so far. From Claude Code v2.1.302, an application needs no configuration for forks to be available: Claude can start one by calling the Agent tool with `subagent_type: "fork"`.

An application that doesn't want forks turns them off with an `Agent(fork)` deny rule. In Python, the rule goes in `disallowed_tools`:

```python
options = ClaudeAgentOptions(
    disallowed_tools=["Agent(fork)"],
)
```

TypeScript uses the camelCase option:

```typescript
const options = {
  disallowedTools: ["Agent(fork)"]
};
```

The rule is narrow. It blocks only the fork subagent type, so `performance-optimizer`, `code-reviewer` and other subagents still run.